# Questions and answers: controlling cost when enabling PR Steward

PR Steward is a Claude feature that works on GitHub pull requests, addressing review feedback and attempting to fix failing checks and merge conflicts.

**What pays for the work?**
Usage credits in the Claude organization do. They are a prerequisite, and a person who has only the Claude Ship Admin permission asks an Owner to add them, and to turn on the GitHub connector, before starting.

**Does turning PR Steward on set a limit?**
No. Clicking the **Steward** switch on the **Claude Ship** page and then **Turn on** enables it for the organization. PR Steward has no spend limit of its own until one is set.

**Where is the monthly limit, and who sets it?**
It is at **Organization settings > Usage**, under **Services**, in the **PR Steward** row. With only the Claude Ship Admin permission, you ask an Owner to set it before you continue. That Owner also chooses a build environment if PR Steward needs one.

**Can PR Steward end up running before the limit exists?**
Yes. When no repository is listed yet, adding one opens a dialog about what Claude does on the added repositories. Selecting **Steward** there turns PR Steward on for the organization and those repositories ahead of any spend limit. Clicking **Not now** keeps the repository listed instead.

**What is preselected in that dialog?**
**Code review** is, and Code Review is billed. To change that for a repository, set when reviews run or turn Code Review off.

**Is there also a per-repository control?**
Yes. Click **Edit** beside the repository, then **Change** beside **Steward spend cap**, and enter US dollars.